**If I promote someone to `admin` in our Claude Console organization, what exactly am I handing them? I only want them to help with adding and removing people.**

You're handing them more than that, but no narrower role does the job. Of the five organization-level roles in Claude Console (`user`, `claude_code_user`, `developer`, `billing` and `admin`), `admin` is the only one that can manage users.

It also includes everything the other four allow: playground, Claude Code, managing API keys and managing billing details. On top of that, the role unlocks credentials for the Admin API, which manages the organization programmatically. Only members with the admin role can provision a Console Admin API key (`sk-ant-admin...`), and a user needs it to obtain an access token with the `org:admin` scope.